**Q: Too many configs for my first screening pass on the Claude API. Just cut the priciest models on the price list?**

Don't go by list price. The quick first pass of a latency search screens configurations, each a combination of Claude model, effort and thinking, on a subset of your eval. When it can't hold all of them, put off the ones with the highest measured cost and seconds per task. The acceptance check of about twenty requests per configuration has already given you tokens and seconds to work from.

Whatever you defer, keep every model in the pass at its default settings. That way no model is left out whole.